To control how long answers take, the developer of a bike-share operations assistant sprinkles phrases such as "be quick" and "think very hard" through different prompts. The assistant runs on Claude Fable 5, and its jobs range from labeling rider complaints to replanning where bikes are stationed across a city.

Claude Platform has a setting built for this. Effort is the primary control on Claude Fable 5 for trading intelligence against latency and cost. The levels map to kinds of work:

- `high` is the default choice for most tasks.
- `xhigh` is for the workloads most sensitive to capability.
- `medium` or `low` suits routine work.

For the bike-share assistant, complaint labeling is routine and belongs at `low` or `medium`. Everyday operations questions start at `high`. If the citywide replanning is the job where capability matters most, it gets `xhigh`.